`MessageAccumulator` is a helper class in the Claude Java SDK that assembles the final message from streaming events. The result covers the content, the tool calls, the stop reason and the usage. Because the helper does this assembly, application code should not join the deltas (the incremental pieces in the stream) on its own.

```java
MessageAccumulator accumulator = MessageAccumulator.create();
try (StreamResponse<RawMessageStreamEvent> streamResponse = client.messages().createStreaming(params)) {
    streamResponse.stream().forEach(accumulator::accumulate);
}
Message message = accumulator.message();
```